**Two prompt cleanups compared: what each one bought**

Cleaning up an outdated prompt can pay in different places, or not at all. Two measured cases from eval-driven cost-reduction work on Claude-powered apps show the range. A cell here means one pairing of a model and an effort level.

*Case one: direct savings that never came.* A dated opener demanded plan files, a re-read after every edit and a full test-suite run after every change. On audit it looked like an obvious cost win. A check of which instructions the model engaged with found the forced-reasoning ritual fully ignored and a plan-file instruction obeyed in 17 of 20 runs. Removing everything, the obeyed part included, saved nothing. Turn count and context growth set the per-run cost, and the opener text did not.

*Case two: a cheaper cell revived.* In one migration, the mid-tier model at low effort scored 0.64 with the dated prompt and 0.98 after transcript-driven cleanup on the frozen model. That recovery came from the round-3 cleanup. Whether the lighter mechanical audit, done before the model × effort search, recovers such cells alone is untested; an earlier program suggests that it closes much of the gap, which is suggestive only.

*What follows for practice.* The first case shows why an audit finding is not a cost estimate: the audit says what is wrong, and measurement alone says what it costs. The second shows that a failing verdict on a cheaper cell expires once the prompt changes. After the prompt climb, one cell is therefore tested again "down-left": either one effort notch lower, or one model tier lower at the effort level that just passed.